**Q: Admin here. How do I block users from sending designs to Canva etc. in Claude Desktop on 3P?**

Set `artifactsConnectorsEnabled` to `false`:

```json
{
  "artifactsConnectorsEnabled": false
}
```

Sending designs to other apps is available in Claude Desktop on third-party (3P) 20.10192.0 or later, and in those versions this key stops it. The key has a second effect: it also stops live artifacts, the interactive pages that Claude saves on the device, from calling users' connectors.

There is one organization-level case where you don't need the key. Users in a HIPAA-ready organization can't send a design to another app, and this rule applies to organizations on the Enterprise Admin Console.